**Q: We're a Vercel shop. What's the way to launch the Claude Cookbook's Claude Agent SDK research agent from our JavaScript code?**

Use Vercel Sandbox with the image built from the "Hosting your agent" notebook's `hosting/Dockerfile`. The agent inside is still the Python one, and your code only creates the sandbox and starts the server:

```js
import { Sandbox } from "@vercel/sandbox";
const sbx = await Sandbox.create({ image: "research-agent", ports: [8000] });
await sbx.runCommand({ cmd: "./hosting/entrypoint.sh", args: ["serve"], detached: true });
```

`Sandbox.create` takes the image name and lists port 8000, which the deployment exposes with a URL. In `runCommand`, `serve` goes in `args`, separate from `cmd`, along with `detached: true`. Persistence of sessions requires something mounted at `/data`.